A request to plot a parabola, a circle or a sine curve is the kind of situation that one Claude plugin component is described as serving. The same description extends to lines, inequalities, polar or parametric curves and surfaces in 3D, and it includes tasks from physics or engineering. In each case the person wants to see the graph of a formula. The component meant for these requests is graphing-calculator, part of the Graphing Calculator plugin in the Claude marketplace.